An epidemiologist started the Linux version of the Claude Science app under Windows Subsystem for Linux (WSL) and got `The database is on /mnt/*`. The folder in question held months of outbreak models, and he was about to drag it somewhere else.

The error means Claude Science's data folder is on a Windows drive, which the app can't use under WSL. Because the folder had work he needed, he should not move it or remove the database, even if the message says to. The safe order is:

1. If he uses Claude Science in Windows too, quit it from its notification-area icon.
2. Before starting Claude Science again, copy the whole folder somewhere safe.
3. Contact Claude support.

The standalone app has closed and Claude Science is now in Claude; access ended on December 16, 2026 (January 8, 2027 for Enterprise).